**Questions and Answers: Rate Limiter Types in the Claude API's Beta Workspace Rate Limits**

*What is `BetaWorkspaceRateLimitType`?*
It is the rate limiter type used by the Claude API's beta endpoints for workspace rate limits. It identifies which kind of limiter a limit is.

*How many values can it take?*
There are nine. The API reference writes the definition this way, naming three of them:

```
BetaWorkspaceRateLimitType = "fast_itpmca" or "fast_otpm" or "input_tokens_per_minute" or 6 more
```

*What else is defined with it?*
Two objects accompany the type in the workspace rate limits reference. Their names are `BetaWorkspaceRateLimitUpdateValue` and `BetaWorkspaceRateLimitValue`.

*Which type does an organization's input-token limit have?*
Anthropic's reference says that on current models it usually has the type `input_tokens_per_minute_cache_aware`. That type does not count cache reads, which are input tokens read from the cache. The statement is qualified in two ways: it concerns current models, and it describes the usual case rather than every case.

*Does an input-token limit on a workspace take the place of the organization's limit?*
It does not. A workspace limit applies in addition to the organization's limit, and this holds whether the workspace limit has the type `input_tokens_per_minute` or the type `input_tokens_per_minute_cache_aware`. Choosing one of these types over the other changes how cache reads are treated for the workspace, but the organization's limit stays in effect in both cases.